A Python developer at a small newsroom wants Claude to copy text from a website into an editor open on a desktop, without waiting for each full response before acting. The beta browser and computer toolsets in Anthropic's Python SDK fit, driven by the tool runner, which runs the agentic loop. `MyBrowser` and `MyDesktop` are your own driver classes, and `backend`, `display`, `url_policy` and `confirm` are also yours.

```python
with (
    MyBrowser(backend, url_policy=url_policy) as browser,
    MyDesktop(display, confirm=confirm) as desktop,
):
    runner = client.beta.messages.tool_runner(
        model="claude-opus-5-6",
        max_tokens=1024,
        tools=[browser, desktop],
        messages=[
            {
                "role": "user",
                "content": "Copy the heading on example.com into the open text editor.",
            }
        ],
        stream=True,
        run_tools_eagerly=True,
    )
    for stream in runner:
        print(stream.get_final_message())
```

One `with` statement opens both drivers. Setting `run_tools_eagerly=True` allows a tool call to begin while the response is still streaming, and `get_final_message()` gives the finished message from each stream.